**Sign-ins failed right after I changed the ID token algorithm for Sign in with Claude**

*I saved RS256 in the Claude Console and changed my library to RS256 at the same moment. A sign-in got rejected anyway. Isn't the change instant?*

It isn't instant. For Sign in with Claude (beta), a switch of the ID token signing algorithm takes effect within 2 minutes. Until it does, an ID token might be signed with either ES256 or RS256. A library that accepts just one algorithm might reject a sign-in during that window, which would explain a failure right after saving. If your library allows it, accept both ES256 and RS256 while the switch is in progress.